**Q: If a backup model errors out mid-chain on a non-streaming Claude call, does the refusal middleware give up? Asking for C#, curious about Ruby.**

**A:** Neither SDK gives up. In the client-side refusal fallback middleware (beta), both move to the next entry in the fallback list when a non-streaming retry returns an error. They part ways when the last entry fails: C# raises that entry's error, whereas Ruby hands you the refusal.

C# has one more step. After a 400 error, it first resends the retry once without the credit token, but only if that retry had a token and its entry had fields other than `model`. An entry that sets `model` alone doesn't get this resend, and the next entry runs.